`context.WithTimeout(context.Background(), 5*time.Minute)` gives an Anthropic Go SDK call one 5-minute allowance that all of its attempts share. When the SDK retries the request, the context's clock keeps running instead of starting over. A limit per attempt is a separate setting, `option.WithRequestTimeout()`, placed after the params argument.

```go
ctx, cancel := context.WithTimeout(context.Background(), 5*time.Minute)
defer cancel()

message, err := client.Messages.New(
	ctx,
	anthropic.MessageNewParams{
		MaxTokens: 1024,
		Messages: []anthropic.MessageParam{
			anthropic.NewUserMessage(anthropic.NewTextBlock("Explain goroutines briefly.")),
		},
		Model: anthropic.ModelClaudeOpus5_6,
	},
	option.WithRequestTimeout(20*time.Second),
)
```

Here each attempt may take 20 seconds, and the call as a whole ends by the 5-minute mark.